An immunologist's reads mapped well, yet she still doubts that the experiment captured real open-chromatin signal. The nf-core/atacseq 2.1.2 reference in the bio-research plugin (anthropics/knowledge-work-plugins) offers three checks on ATAC-seq signal quality.

FRiP, the fraction of reads in peaks, is rated good above 30%, acceptable at 15-30% and poor below 15%. TSS enrichment, the signal at transcription start sites, is rated good above 6, acceptable at 4-6 and poor below 4. Fragment sizes should show nucleosomal periodicity, at about 50 bp for nucleosome-free fragments and about 200 bp for mono-nucleosome fragments.

Her sample has a FRiP of 22% and a TSS enrichment of 7, so the reference's bands rate it acceptable on the first metric and good on the second. She then looks for the two fragment sizes.